Only the newest checkpoint (a signed commitment to the log's entries) is ever available from the beta Access Transparency transparency log, so older ones exist for you only if you saved them when they were served. A saved checkpoint becomes useful later: pass its tree size to the Compliance API, and you get a proof extending to the latest published checkpoint. The call for this is `GET /v1/compliance/transparency_log/consistency?from={size}`.